Before forwarding a name-screening memo to a client who makes garden tools, an associate asks whether she can copy its registration numbers and dates straight into her letter. Memos from `/ip-legal:clearance`, in the ip-legal plugin of Anthropic's claude-for-legal repository, end with a Citation verification notice that answers her. It says that every case, registration number, statute and database result in the memo must be verified against the authoritative source before anyone relies on it. It names registration numbers, class designations and first-use dates as the most common sites of error, and it closes with an instruction: "Do not cite a result you cannot open." So the associate opens each cited record, confirms the number, the classes and the first-use date, and leaves out any result she cannot open.